Before launch, the developer of a pet-adoption matching chat lists the failures that her TypeScript code must catch. She created the conversation object with only a model, a token limit and a system prompt.

That object is the SDK helper for message threads (beta, `@anthropic-ai/sdk` 1.2.0 or later), which let the Claude Messages API briefly store a conversation. With default settings, two errors reach her code. `thread_fingerprint_mismatch` is a 400 returned when a fixed field such as `model` or `thinking` changes within a thread. `thread_unsupported_request` means the API refused to use a thread.

A third problem is quieter. When the API can't store a particular conversation, the default helper replays it in full on every turn.

Passing `unsupportedRequestBehavior: "continue_unthreaded"` to `client.beta.messages.thread({ ... })` handles the refusal and the repeated replays by dropping the `thread` field from then on. The mismatch error remains hers to handle.